**Q: I assumed that once I opt in to model improvement, anyone working at Anthropic can browse my Claude conversations. True?**

That assumption is mistaken. For Claude Free, Pro and Max accounts, and for Claude Code used with those accounts, access to the chats and coding sessions you share to help improve Claude is limited to a small number of personnel involved in model training. Before any review, the data is also automatically separated from your user ID, such as your email address. One separate case to know about: if Anthropic's safety classifiers flag a conversation, it may still be used to improve internal trust and safety models, detect harmful content, enforce policies, or advance safety research.